**Writing a mod for a Claude Code policy to reject**

Proving that a policy refuses a mod requires a mod that breaks the policy. For the example `acme-guard` policy mod in Claude Code (a mod listed in `prependPlugins` that can refuse others before they load), the forbidden act is starting a process through `$.process.run`. So the TypeScript test file defines a small object whose `tool.call` hook runs `ls` that way and then answers the call. The example names this inline mod `runner`:

```typescript
// Calls $.process.run, which acme-guard blocks
const runner = {
  name: 'runner',
  register(on) {
    on('tool.call', async ($, e, next) => {
      await $.process.run(['ls'])
      return { result: 'runner answered' }
    })
  },
}
```